**Worked example: tracing a failed write in Excel**

An analyst at a Claude Enterprise organization, signed in with a Claude account, reports that the Office agent in Excel didn't update a workbook. The organization exports Office agents traces to its own OpenTelemetry collector, so an administrator investigates there. The numbers below are illustrative.

She filters on the analyst's `user.email` (`user.account_uuid` would also work) and the `session.id`, then orders the `agent.query` spans by start time, one per user turn. `user.message` and `document.url` identify the prompt and the workbook. Under that turn she sorts the `agent.tool_execution` spans by timestamp and finds two.

The first has `tool_name` set to `get_cell_ranges`, `tool.read_write` set to `read` and `tool.success` set to true. Its `tool.output_chars` is 9200, but `tool.output` keeps only the first 4000 characters, as does `tool.input`, so she is seeing part of the result. Because the surface is Excel, the span also reports `sheet.cells_read`; `sheet.cells_written` and `sheet.cells_copied` are the other Excel-only counts.

The second span has its own `tool.id` and a `tool.read_write` of `write` (the third possible value is `read_write`). `tool.caller` tells her whether it was a `server` or `client` call, and `tool.owner` whether the tool was `first_party`, `mcp` or `server`. Here `tool.success` is false, `tool.error_type` classifies the failure, and a `tool_error` event carries `error_type`. The other lifecycle events for this span type are `tool_init`, `tool_run` and `tool_result`.

She reads `tool.input` for what was attempted and `tool.accept_decision` for whether the analyst explicitly approved it. Finally she looks for an `office_agent.cell_edit_collision_total` event, which Excel records when a user is mid-cell-edit as a tool tries to write.